An `idle` status on a Claude Managed Agents session is not a sufficient signal for archiving or deleting while a workflow run is open in that session. Both `sessions.archive()` and `sessions.delete()` might return a 400 even though the session is `idle`, and an archive that does succeed ends the run. Before making either call, ask the agent to stop its runs, or wait until each run has ended.